Comparing a company with its rivals in an S&P Global earnings preview takes seven columns: Ticker, Company, Mkt Cap ($B), LTM P/E, NTM P/E, YTD % and 1-Yr %, with the previewed company's row highlighted. Breaking its revenue down by business segment takes four: Segment, Latest Q Rev ($M), % of Total and y/y Change. Neither figure is a Chart.js chart. Both are HTML tables, namely the competitor comparison table and the business segment revenue table specified by the earnings-preview-beta report template in anthropics/financial-services.